**Identity providers and seats in a Claude Enterprise domain claim**

Domain claiming is the process in which an organization's admin claims the company's email domain for Claude Enterprise. Every personal Claude account on that domain (Free, Pro, Max or Ultra) closes, and each account holder decides before a deadline whether to bring data into the organization's Enterprise workspace. The deadline is at least 30 days after the admin starts the claim.

Two separate prerequisites matter during this period. The first is membership in the company's identity provider, or IdP, the system behind the organization's single sign-on (SSO). After migration, people sign in to Claude through SSO with their work email, so a person missing from the IdP cannot get into the Enterprise workspace. Anyone in that position should contact the IT admin and make sure they are added before the claim deadline passes.

The second prerequisite is a seat. The option called "Bring what you can" moves existing personal data into the Enterprise workspace, and it works only once the organization's admin has added the person with a seat. Someone who has not been added with a seat has to ask the admin before the move is possible.

Even with a seat, "Bring what you can" is unavailable when the organization has turned on HIPAA readiness or customer-managed encryption keys (CMEK). In those organizations the only choice is "Start fresh," which leaves existing data behind and closes the personal account.